**Q: If I take a Java 8 app to Java 17 with the code-modernization plugin for Claude Code, it rewrites the whole thing in modern style, right?**

No. A version move like that uses `modernize-uplift`, which keeps your existing code and fixes only what the new version breaks. The same applies to moves such as .NET Framework to .NET 8 or Spring Boot 2 to 3. The work is driven by a delta catalog, a list of the breaking changes that your particular code actually hits. The command starts with one pilot unit, writes down the lessons from it, and then proceeds in batches. Its proof is the same test suite run on both versions.

```
modernize-uplift <name> [source-version] [target-version]
```